**Sealed Safety Data storage and its companion setting**

**Sealed Safety Data storage** and **Safety Case and Transcript storage** both appear on a Claude Platform workspace's Data retention page for Enterprise Frontier Safeguards (EFS), a beta feature. Select the same customer-owned bucket under each. A different bucket under the second setting might not receive Transcripts and Safety Cases, even if the save succeeds. When you save, Anthropic checks that the bucket is set up for Transcripts and Safety Cases. If it refuses the bucket, the whole save stops.